Two former classmates meet for coffee, each stuck on the half of a startup they never learned. One ran a catering business and cannot write software. The other is a backend developer who has never priced a product or pitched an investor. Anthropic's "The founder's playbook: Building an AI-native startup" describes both gaps as closable. According to the playbook, in an AI-native startup someone with no engineering background can build production software that brings their idea to life. A technically adept founder with little business knowledge, it says, can easily produce a go-to-market strategy, a financial model and a highly polished pitch deck. The caterer's missing piece is the software and the developer's is the business material, and the playbook names both as examples of how AI-native startups are transforming what it means to be a founder.